**Getting an invoice-checking agent to the point**

An agent on the Claude API that checks invoices might write paragraphs of lead-in before its verdict, and each of those tokens delays completion. Describing the wanted format in the prompt, with a sample answer, cuts the narration. Giving the agent a tool to call when it submits its result, with a schema that defines the whole output, constrains it more tightly. Both are forms of specifying the output shape. A format that is too narrow could drop a detail the check requires, so quality has to be confirmed on an eval.